The warehouse supervisors at Priya's company want no more product tips from Anthropic, while the analysts like reading about new Claude features. As an Owner on the Enterprise plan, Priya looks for a way to stop the emails for one group and keep them for the other.

**Email updates from Anthropic**, the setting that controls these emails about new features, tips, and occasional offers, can't be turned off for only some members. It applies to the whole organization. If Priya turns it off, the analysts lose the emails along with the supervisors, and while the setting is off, members cannot restart the emails on their own.

The approach that fits is to leave the setting on and handle it person by person. Each supervisor can unsubscribe at any time using the link in any marketing email, and the analysts keep receiving theirs.